# Glossary: terms for client-side refusal fallback on Claude Platform

**Client-side refusal fallback.** A beta Claude SDK feature that retries a refused request on other models. It's in beta on the Claude API, Microsoft Foundry, Claude Platform on AWS, Amazon Bedrock (bedrock-runtime included), and Claude Models on Google Cloud, whether Anthropic managed or Google managed.

**Refusal.** A response with `stop_reason: "refusal"`. This is the only trigger for a retry.

**Supported model.** One of twelve: the Fable models `claude-fable-5-2`, `claude-fable-5-1` and `claude-fable-5`; the Mythos models `claude-mythos-5-2`, `claude-mythos-5-1` and `claude-mythos-5`; the Opus models `claude-opus-5-6`, `claude-opus-5-5` and `claude-opus-5`; `claude-sonnet-5-6` and `claude-sonnet-5-5`; and `claude-haiku-5-5`.

**Handler.** The C# name for the middleware, `BetaRefusalFallbackHandler`. Its state is made with `BetaFallbackState.Create()` and applied with `using (state.Use())`.

**Interceptor.** The Java name, `BetaRefusalFallbackInterceptor`. Java builds the state with `BetaFallbackState.create()` and supplies it through `RequestOptions.builder().fallbackState(state)`.

**`betafallback`.** The prefix of the Go names: `betafallback.BetaRefusalFallbackMiddleware()`, the state `&betafallback.BetaFallbackState{}`, and `betafallback.WithBetaFallbackState(state)` for passing it.

**`RefusalFallbackMiddleware`.** The PHP middleware. Its `new BetaFallbackState()` goes in the constructor's `state` or in the `fallbackState` request option.

**Fallback list.** An option in every SDK that has the middleware, with no default. Its entries have the shape of a `fallbacks` entry and run in order.

**`fallbacks`.** A request parameter that can't be combined with the middleware. Setting it raises an SDK error before the request is sent.

**`best_effort`.** The `mode` used when the middleware sends a refusal's credit token, so that a failing token leaves the retry intact.